While reviewing which tools his team's plugins add, an engineering lead named Daniel sees two unfamiliar names and asks what each one is for before he approves their use.

Both belong to the Context7 plugin in the Claude marketplace, which provides Upstash's Context7 MCP server for documentation lookup. The plugin has two main tools:

- `resolve-library-id` matches a library name to a Context7-compatible identifier. An identifier looks like `/supabase/supabase`.
- `query-docs` retrieves documentation for a specific library.

So one tool handles naming, turning what a person calls a library into the identifier that Context7 recognizes, and the other fetches the documentation. They serve Context7's purpose of pulling current, version-specific docs and code examples from source repositories into the model's context.